**Q: Am I right that Specter's Claude plugin has separate tools for lists and for saved searches?**

Yes. The Specter plugin, listed in the Claude marketplace under "Company discovery & research," names four tools for lists and two for saved searches.

List tools:
- `create_list`
- `delete_list`
- `get_lists`
- `get_list_items`

Saved-search tools:
- `create_saved_search`
- `delete_saved_search`

The two groups correspond to two uses that Specter describes in its listing. Users can build lists of companies and people, and they can revisit saved searches to discover new matches, in both cases without leaving the Claude conversation.